**I put `x-mcp-header` on a tool parameter with `"type": "number"`, and an MCP client dropped my tool. Aren't numbers primitives?**

The type `number` is explicitly not permitted here. In Model Context Protocol (MCP) revision 2026-07-28, `x-mcp-header`, the annotation that mirrors a tool parameter into an `Mcp-Param-{name}` HTTP header, may be applied only to parameters of three primitive types: integer, string and boolean. A Streamable HTTP client must exclude a tool that violates this from the `tools/list` result, which explains what you saw.

If the value is always whole, declare it as an integer. Integer values have a limit of their own: they must lie within JavaScript's safe range, from −2^53+1 to 2^53−1.